Advertisers on Quora who want Claude's help with targeting by question, topic or keyword, with Promoted Answers, or with creative and bidding can find a plugin for that work in the Claude marketplace. The same plugin also addresses conversion tracking, attribution, reporting and campaign optimization. Automations.app made it, and it appears under the name Quora Ads Optimizer - Automations.app.